**Does Claude obey instructions found in tool output?**

*New to tool use on the Claude API. My app runs the tool and sends the output, so Claude trusts whatever that output tells it to do, right?*

No. Claude is trained to regard instructions inside a tool result as third-party content that may be untrusted. A tool result is the `tool_result` block in which your application returns a tool's output. Directions that show up there can look like prompt injection, meaning outside text that tries to steer Claude.

This applies even when you wrote the directions yourself. If your code adds an instruction to the `tool_result` content, Claude may decline to act on the result or may ask the user to confirm the instruction. Use the block for data and deliver your directions outside it.